**Q: How big is Lawstronaut's legal dataset, and where do the records come from?**

The Claude marketplace listing for the Lawstronaut plugin puts the figure at 52+ million legal records. It calls these records verified and says they are sourced directly from official authorities. The listing's headline states it this way: "52+ million verified legal records, sourced directly from official authorities." Both the count and the sourcing are claims made in that listing. Claude reaches the records through the Lawstronaut MCP, the Model Context Protocol server that the plugin connects to.